Legacy Claude artifacts, which are made in a chat and show "Share & copy link" on Team and Enterprise plans, don't appear under Published artifacts in Organization settings > Artifacts. Only the creator can unshare one, and it can't be transferred. If the creator has left your organization, you can add that person back with the same email address so they can unshare it. Enterprise plans have a second route: permanently deleting the chat it was made in through the Compliance API.